Three bug reports land on the desk of a developer whose orchestra-library agent keeps notes about sheet-music loans. One job never started, one lost a note quietly, and in the third the agent said that it couldn't save. She had been searching only the session events.

With Claude Managed Agents (beta) on self-hosted workers, each kind of memory store failure surfaces in a different place. The worker is the process on her host that claims queued work items.

- **Mount failure:** the worker logs it and fails the work item. The session stays idle and emits no error event.
- **Sync failure:** it is written to the worker's log alone, and the session is never told.
- **Refused write to a read-only store:** the agent receives a tool error.

Her first two reports can be explained only from the worker's log, so that is where she has to look.